Priya maintains the build tooling at a game studio. She wants her team's Claude Code plugin to react at particular moments, for instance just before a tool is used or just after, and she does not know which moments she can attach to.

Hooks are the plugin feature tied to such events, and the Plugin Developer Toolkit (plugin-dev) has a skill for hook development. That skill covers the PreToolUse, PostToolUse and Stop event types, along with 6 other event types, nine in all. It is one of the toolkit's 7 specialized skills for building Claude Code plugins.

To reach it, Priya can put a plain question to the toolkit:

```
how do I create a PreToolUse hook?
```

A question like this loads the relevant skill automatically.